**Q: We want our own server to inspect a prompt and say no before Claude ever works on it. Which Anthropic feature is built for that?**

Inference hooks. They sit inline in the request path: each governed prompt goes to your organization's AI security server ahead of inference, and that server can deny the prompt in real time.

People sometimes reach for the Claude Compliance API here because security teams use it too, but the timing is wrong for this job. The Compliance API retrieves records after the fact, so by the time you read something through it, the activity has already happened. Choose inference hooks when the decision has to come before Claude processes the prompt, and the Compliance API when you need to look back at what took place.